No account, sign-up or login is required to search for a UK tradesperson through Claude. A person only has to say in plain English what needs doing and supply a postcode, which must be a valid UK one. Those two inputs are all that the Checkatrade plugin, listed in the Claude marketplace, requires in order to be used.